Beta names for a Claude Message Batch, an asynchronous bundle of Messages API requests, are listed on the outermost creation struct, next to the slice of requests. A Go program sends that struct through `client.Beta.Messages.Batches` and gives the names as `[]anthropic.AnthropicBeta`. In the Claude Go SDK the field is `Betas`, and the struct that owns it is `BetaMessageBatchNewParams`.

```go
// betas is a []anthropic.AnthropicBeta
// requests is a []anthropic.BetaMessageBatchNewParamsRequest
batch, err := client.Beta.Messages.Batches.New(ctx, anthropic.BetaMessageBatchNewParams{
    Requests: requests,
    Betas:    betas,
})
```